**Code review: a baseline checker for Compliance API effective settings (Python)**

This Python function receives the parsed JSON from the Claude Compliance API's `GET /v1/compliance/organizations/{org_uuid}/settings` and compares it with a documented baseline:

```python
def check(response, baseline):
    rows = {r["name"]: r["value"] for r in response["settings"]}
    return {n: bool(rows.get(n, False)) == want
            for n, want in baseline.items()}
```

**Comment 1: the default is wrong.** Falling back to `False` treats an absent row as "off". The endpoint omits any setting that the organization's administrators cannot change, whether Anthropic policy governs it or it is unavailable there. Report that as a separate outcome.

**Comment 2: values are not all booleans.** A row consists of `name`, `type` and `value`, with `type` being `boolean`, `integer`, `string_list`, `provisioning_mode` or `data_retention`. While `content_redaction_enabled` is a boolean, `ip_allowlist_ip_ranges` is a list such as `["10.0.0.0/8", "203.0.113.0/24"]`, and `data_retention_periods` is an object such as `{"chat": {"type": "fixed", "timescale": "day", "duration": 90}}`. Calling `bool()` discards that content.

```python
def check(response, baseline):
    rows = {r["name"]: r["value"] for r in response["settings"]}
    result = {}
    for name, want in baseline.items():
        if name not in rows:
            result[name] = "not controllable by administrators"
        else:
            result[name] = "match" if rows[name] == want else "mismatch"
    return result
```

**Comment 3: write the baseline in terms of enforced values.** An allowlist that is on with no active range yields `ip_allowlist_enabled: false`. Turning code execution off makes `code_execution_network_egress_enabled` false, and `sso_provisioning_mode` shows a configured SCIM mode only while directory sync is enabled. These are the results that an attestation of retention, redaction, single sign-on, allowlist and session-duration controls should test, and the check runs without administrator Console access.